`tmux set -g allow-passthrough on` and `tmux set -g focus-events on` set the two tmux options that a Claude Code mod's `Image` element needs in order to draw a picture inside tmux. Run the command for each option that isn't already set as required:

```bash
tmux set -g allow-passthrough on
tmux set -g focus-events on
```

Next, detach from tmux, attach again, and restart Claude Code. Another restart is needed whenever tmux is attached from a different terminal. Adding both lines to `~/.tmux.conf` keeps the options across tmux server restarts.